"How many firms would I actually be choosing from, and are any of them outside my own country?" The question comes from a startup founder who is open to hiring an agency abroad and doesn't want to rely on a small pool or on unchecked testimonials.

Clutch's listing in the Claude marketplace gives three figures. It claims access to data on 430,000+ vetted companies, spread across 150+ countries, together with 300K+ verified client reviews. The company count shows the size of the pool, the country count shows its geographic reach, and the review count shows how much client feedback is available. These numbers, and the words "vetted" and "verified," are Clutch's own claims. The founder reaches this data from Claude by choosing "Add to Claude" on the Clutch.co listing.